**Q: I just cloned Anthropic's claude-quickstarts repo and I'm looking at the Browser Use Demo. Does it come with tests, and what do I need to install before I can run them?**

Yes. The Browser Use Demo, a reference implementation of browser automation with Claude using Playwright and a Streamlit interface, has a pytest test suite in `browser-use-demo/tests/`. Its test README gives two ways to install the test dependencies. The first uses a requirements file:

```bash
pip install -r test-requirements.txt
```

The second installs the project with its `test` extras:

```bash
pip install -e ".[test]"
```

The README presents these as alternatives, so one of them is enough. After either command, `pytest tests/` runs the suite.